A team choosing where to deploy Claude doesn't lose thinking support by picking Microsoft Foundry, Claude Platform on AWS, Amazon Bedrock (bedrock-runtime included) or Claude Models on Google Cloud (whether Google managed or Anthropic managed) over the Claude API. On each of these, and on the Claude API itself, the status of the `thinking` feature is stable. Regarding ZDR, short for zero data retention, thinking counts as eligible, although Covered Models are subject to restrictions.